# Primary thread or subagent: where should slow work live?

A Claude Managed Agents session (beta, header `managed-agents-2026-04-01`) with async tools can run work on its primary thread or on a subagent's thread. Three behaviors affect the choice.

**Reauthentication favors the primary thread for long MCP Tasks.** An MCP Task is a call that an MCP server runs beyond the usual MCP tool time limit, for up to 24 hours, while the agent continues other work. It needs a server that supports the MCP Tasks extension and protocol version `2026-07-28`, and that server picks which calls become tasks. If the session requires reauthentication before the task ends, the session goes idle with an error and the script never gets its result. On Claude Platform on AWS, this occurs 6 hours after the last user event. A `user.message` sent before then avoids it, but that message doesn't reauthenticate a subagent's thread. On first-party Claude Managed Agents, it can occur once a session is several days old, so begin long tasks in a new session.

**Subagent replies can lag.** The final reply to the primary thread is held until the subagent's turn ends, although the subagent can send a message earlier. A subagent can also read a script's output and wait without replying. The server can remind it once, at the price of one more model request.

**Subagent events span two streams.** A subagent's call that waits on you shows up on the primary thread's stream immediately, but a result that the server writes for it appears on the subagent's stream. If you deny the call or the server closes it, the primary stream also gets a copy of the error result. The copy can precede the call's event, so never start a call that already has a result. An archived subagent thread might produce no copy.